**`zod` in the Anthropic TypeScript SDK**

`zod` is an optional peer dependency of the Anthropic TypeScript SDK (`@anthropic-ai/sdk`). The CLAUDE.md of anthropics/anthropic-sdk-typescript gives the reason: callers pass their own zod schemas to the SDK's helpers. Since the schemas come from the caller, the SDK has to use the caller's copy of the library.